A résumé-parsing service describes the JSON it wants with one hand-written schema dictionary and reuses it everywhere: single requests, live streaming, token estimates and overnight bulk jobs. Before upgrading to the `anthropic` Python SDK 1.x, the developer needs to know which of those call sites will break.

Any of them that passes the dictionary as `output_format` is affected, in one of two ways. The parameter is gone from `beta.messages.create()`, from `beta.messages.count_tokens()` and from batch params. On the helpers `messages.stream()`, `messages.count_tokens()` and `beta.messages.stream()`, it survives, but a dict value that used to be accepted now raises `TypeError`.

One edit covers both groups, with `schema` standing for the service's JSON schema:

```python
output_config={"format": {"type": "json_schema", "schema": schema}}
```

Where `output_config` is already passed, the `format` key merges into it.